The controller at a growing restaurant-supply distributor assumes that a tool aimed at small businesses will only read entry-level bookkeeping software. Her company keeps its books in a bigger system, and she wants to know whether she can still reconcile the month with it.

If that system is NetSuite, she can. The month-end-prep skill in Anthropic's small-business plugin treats NetSuite as a ledger of record, meaning it can hold the books being closed, and notes that it is common at the larger end of the small-business segment. Two things supply the data for the close: NetSuite reports and SuiteQL. Together they provide the profit and loss statement (P&L) and the register. The mapping is in `reference/v2_sources.md`. When the NetSuite connector is missing, the skill tells Claude to ask for the P&L and the month's transaction detail as two exports.